**Q: "Create an analytics dashboard" is my whole prompt. What can I add to get something richer out of a current Claude model?**

Add modifiers, meaning words that ask for more quality and detail. Framing an instruction this way can improve Claude's output, and it is one of the recommended changes when you migrate prompts from earlier generations to current Claude models. Your one-liner would become:

```text
Create an analytics dashboard. Include as many relevant features and interactions as possible. Go beyond the basics to create a fully-featured implementation.
```

The task itself has not changed. The two extra sentences tell Claude how much you want: a wide set of relevant features and interactions, and an implementation that goes past the minimum.